Learners in AI Fluency for Scientists (beta) on Claude Academy build three things during the course. The first is a workspace where Claude already knows their research, so they stop explaining it. The second is an agent that finds the new papers in their field and reports to them every week. The third is a five-task benchmark that shows whether a new model is better at their work.